Opus 4.6, released by Anthropic on February 5, 2026, is a Claude model for complex agentic tasks and long-horizon work. Its launch came with three points for Claude API developers. Adaptive thinking was the recommended configuration:

```json
{"thinking": {"type": "adaptive"}}
```

Manual thinking, which sets `type: "enabled"` together with `budget_tokens`, was deprecated for this model. Finally, Claude Opus 4.6 does not support prefilling assistant messages.